At month end, a finance analyst at a holding company has to explain what each subsidiary spent on phone calls, and she would like the figures pulled automatically from the subsidiaries' Zoom sub accounts. Her colleague in engineering checks which permission the reporting job should request.

Reporting and billing APIs for Zoom Phone are included in the classic OAuth scope `phone:master`, described as "View and manage all sub accounts' Zoom Phone information". The classic scopes reference in the Zoom plugin of Anthropic's knowledge-work-plugins repository names them. Get call charges usage report addresses the spending question. List billing accounts and Get billing account details cover the billing accounts themselves. Get operation logs report and List past call metrics are associated with the scope as well. Because `phone:master` also includes write operations such as Delete a phone site, the job would hold more than reporting access.